For six years, Tomas has kept a teaching journal alongside folders of lesson notes and reading summaries. He suspects that certain classroom problems recur each spring, but rereading everything to confirm it would take weeks.

Personal knowledge synthesis in Claude Cowork answers this need. Cowork is the mode in which Claude takes on complex, multi-step tasks with file access, and it comes with paid plans (Pro, Max, Ultra, Team, and Enterprise). It can analyze notes, journals, or research files to surface patterns, themes, and connections that their owner might have missed.

Tomas connects the folder holding his journal and notes, since Claude can only read and write files in connected folders. He then describes the outcome: "Analyze these journals and notes, and show me recurring themes and connections between them." He reviews Claude's planned actions before letting it proceed.